**When is switching Claude's thinking off the right call?**

Two situations justify it on the Claude Messages API. In the first, you have a short task, you have already set effort to `low`, and your measurements show that it is still too slow. In the second, you run code that was built and tested with no thinking, and you keep thinking off until you can test that code again.

Thinking here means the reasoning that Claude does before it answers. Outside those two cases, lowering effort is the better way to get faster or cheaper responses, since Claude can still think about an occasional hard request. Note that the first case depends on a measurement at `low` effort, so run that test before changing `thinking.type`. The model must also be one that allows thinking to be turned off.